So that each theme could be audited, Anthropic's researchers kept an exact record of which interview transcripts supported it. The themes themselves were assigned by a large language model, which coded every transcript in the corpus against the study's research questions. Answers from the survey module were parsed deterministically instead. This was the analysis method for the interviews with Claude Academy participants in the September 2026 Anthropic Education Report "How people check Claude's work".